**Keeping command docs accurate over time**

For documentation of a Claude Code slash command to keep matching reality, it needs regular review. It also needs a record of what changed and when, a warning ahead of any feature's removal, migration guides for users who upgrade, and an archive so that older versions of the docs remain reachable. The command-development skill of the plugin-dev plugin groups these five recommendations under the heading Documentation Maintenance.